**Finding the error behind a missing Claude Code status line**

Two methods expose the errors of a status line script that isn't showing in Claude Code. You can ask Claude, inside a session, to read your settings file and run the `statusLine` command itself, which brings errors to the surface. You can also capture what the script writes to stderr each time it is invoked, plus the exit code from the session's first invocation. That logging comes from launching Claude Code with the debug flag:

```bash
claude --debug
```